**How do I install Anthropic's customer support plugin from the command line?**

It takes two commands, run in this order:

```
claude plugin marketplace add anthropics/knowledge-work-plugins
claude plugin install customer-support@knowledge-work-plugins
```

The first command adds the plugin marketplace from Anthropic's `anthropics/knowledge-work-plugins` GitHub repository. The second installs the Customer Support plugin from that marketplace, using the identifier `customer-support@knowledge-work-plugins`, in which the plugin name comes before the `@` and the marketplace name comes after it. The Customer Support plugin is designed primarily for Cowork, Anthropic's agentic desktop application, and also works in Claude Code.